A `container` ID belongs in the continuation request whenever the paused Claude API response includes a container, which is the case with the code execution tool. The pause in question is `pause_turn`, returned when the API interrupts its server-side tool loop on a long turn. A continuation sent without the ID runs in a new container, and any files from earlier in that turn are lost.